# Glossary: Six Terms in Claude API Migration Work

These terms come up when a Claude API integration moves from an earlier model generation to a current Claude model.

**Adaptive thinking.** The thinking configuration to adopt on Claude 4.6 and later models. Integrations that used extended thinking should move to it.

**Anti-laziness prompting.** Prompt text that urged an earlier model to be more thorough or to reach for tools more aggressively. Claude 4.6 models are more proactive and might overtrigger on such text, meaning they act on it more than the author intended. Reduce it during migration.

**`budget_tokens`.** A thinking setting that Claude 4.7 and later models refuse with a 400 error. Its spelling depends on the SDK language: `budgetTokens` in Java and PHP, and `BudgetTokens` in C# and Go. When a 400 error appears just after an upgrade to one of these models, look for a forgotten use of it.

**Effort.** The control for thinking depth on Claude 4.6 and later models. It is used alongside adaptive thinking.

**Modifier.** Wording added to an instruction to ask for more quality and detail, which can improve the output of current Claude models. The bare request "Create an analytics dashboard" gains two modifier sentences in this version: "Create an analytics dashboard. Include as many relevant features and interactions as possible. Go beyond the basics to create a fully-featured implementation."

**Prefilled response.** Text that the application itself places in the last assistant turn of a request to steer Claude's reply. Support for it ended starting with Claude 4.6 models and Claude Mythos Preview, so an application that depends on it needs another technique after migrating.